An engineering manager notices that big tasks given to the team's AI coding tool keep stalling whenever a developer steps away and a permission request sits unanswered. He asks whether removing those pauses changes output, and whether other companies have done it.

Anthropic said in August 2026 that Claude Code's auto mode, which replaces permission prompts with a classifier that checks each tool call, lets Claude work autonomously for longer stretches. That makes models built for long-running work, like Claude Opus 5, more practical to leave running for hours on large tasks. On output, Anthropic reported that among Teams & Enterprise adopters, auto mode users shipped about 25% more PRs (pull requests). It also named teams at Adobe, Nuro, Gusto, and Garner Health as already running auto mode as their production default.